**Q: Does the VM behind a Claude Code cloud session talk straight to the internet, or is something in between?**

Something is in between. In an Anthropic-hosted Claude Code cloud session, outbound network traffic from the session's virtual machine (VM) goes through a security proxy. The proxy serves two purposes: logging and abuse prevention.

In practice, when a command in the session makes an outbound request, it passes through that security proxy on its way out of the VM. This applies to cloud sessions that Anthropic hosts, which is the default place for cloud sessions to run.